**Isn't the batch object supposed to contain Claude's answers?**

*I figured that awaiting `client.messages.batches.create()` works like awaiting `messages.create()`, with the replies right there on the return value. Anthropic TypeScript SDK.*

The replies are fetched in a separate step. A Message Batch has been processed once its `.processing_status === 'ended'`, and from that point its results can be read with `client.messages.batches.results()`, which takes the batch's `id`. Loop over the return value with `for await`, and check each entry's `result.type` for `"succeeded"` before touching `result.message.content`:

```typescript
// after processing_status is 'ended'
const results = await client.messages.batches.results(batch.id);
for await (const entry of results) {
  if (entry.result.type === "succeeded") {
    console.log(entry.result.message.content);
  }
}
```

In this snippet, `batch` is the object that `create()` returned.